"Troubleshoot Bash sandboxing" is the Claude Code docs page to consult when a shell command fails after you turn on Bash sandboxing, the feature that runs Claude's shell commands under operating system limits. The recommended approach is to take the failed command's error message and look it up there. For example, with Claude Code started in `~/my-app`, a sandboxed `touch ~/notes.txt` fails with `Read-only file system` on Linux and WSL2, or `Operation not permitted` on macOS, because the home folder is outside the folders that sandboxed commands can write to.